**Predicting how Claude Desktop handles a bad value**

Three outcomes are possible when a bootstrap server (an organization's endpoint for per-user configuration) sends Claude Desktop an invalid value. The app may substitute a specific value, regard the key as set but unusable, or regard it as unset. The second outcome is why plugins' server tools stay blocked after an invalid `managedMcpServers` list arrives. To learn which outcome a given key gets, look it up in the bootstrap response schema and read its `x-whenUnreadable` annotation. Substitution is written `{"applies": <value>}`, set-but-unusable is written `{"unusable": true}`, and a key lacking the annotation falls in the unset group.